Hana administers an outbound gateway at a publishing house, and it forwards only the HTTP headers on an allowlist. A developer asks her to let through the calls that follow one thread of an agent session live.

Those calls go to Stream Session Thread Events, a beta Managed Agents endpoint of the Claude API at `GET /v1/sessions/{session_id}/threads/{thread_id}/stream`. It accepts three optional headers. `anthropic-version` is a string, `anthropic-beta` is an array of `AnthropicBeta` values, and `anthropic-workspace-id` is a string. Hana adds all three to the allowlist, along with the `Authorization` header that this request uses for the API key:

```bash
curl https://api.anthropic.com/v1/sessions/$SESSION_ID/threads/$THREAD_ID/stream \
    -H 'anthropic-version: 2026-10-21' \
    -H 'anthropic-beta: managed-agents-2026-04-01' \
    -H "Authorization: Bearer $ANTHROPIC_API_KEY"
```

This request sets two of the three optional headers and leaves out `anthropic-workspace-id`.